**Deleting one attachment without deleting the project**

*Can I remove a single file from a Claude Enterprise project in the new projects experience? I stored its ID last month and want to use the Compliance API.*

Yes, call Delete file, but give it the file's current ID. In the new projects experience, where Claude coordinates work in one ongoing conversation, each save gives a file a new ID and the previous one returns 404. Your stored ID may therefore be stale, and List project attachments gives the current one. Export the file first if you must keep it. Once the call succeeds, the Compliance API no longer returns the file, and the stored content is then erased.